**Q: I'm new to MCP and learn best from complete examples. What does a realistic prompt look like in the MCP Python SDK?**

Here is one that books a team meeting on whatever day the person supplies. A prompt is a saved message that an MCP server offers, and this one lives on a server whose tools find and book meeting rooms:

```python
@mcp.prompt()
def book_team_meeting(day: str) -> str:
    """Book the team meeting. Give the day as a date like 2027-03-01."""
    return (
        f"Find an available room for eight people at 9:00 a.m. on {day}. "
        "If no room is available at 9:00, try 10:00, then 11:00. "
        "Book the first room you find, "
        "and tell me which room and time you booked."
    )
```

The returned text is the request the team used to type by hand, with `{day}` placed where the date was. `@mcp.prompt()` turns the function into a prompt.